**One agent, too many jobs**

Farah builds an agent with the Claude Agent SDK for a logistics company. It has to audit shipping code, check the tests and summarize configuration files. Each new duty adds paragraphs to a single prompt, and the conversation fills with material that matters to only one job.

Subagents fit her problem. In the Claude Agent SDK, a subagent is a separate agent instance that the main agent can spawn to handle one focused subtask. They serve three purposes that match her complaints: they isolate context, they let several analyses run in parallel, and they apply specialized instructions without adding anything to the main agent's prompt.

Farah can move the audit rules into one subagent and the test analysis into another. She defines them through the `agents` parameter in her `query()` options, and the main agent hands each subtask to the matching one.